Content-type XML tags divide a Claude prompt into labeled parts, one tag for each kind of material. They let current Claude models, including Claude 4.6 and later models and Claude Haiku 4.5, parse complex prompts unambiguously, and they matter most where instructions, context, examples and variable inputs appear together. Giving each type its own tag reduces misinterpretation. In this sketch, `{{EMAIL}}` is a placeholder for the changing text:

```xml
<instructions>Draft a brief reply to the email.</instructions>
<context>The sender is a longtime customer of a bicycle shop.</context>
<input>{{EMAIL}}</input>
```